`GET /v1/organizations/plugins` is the list endpoint of the Plugins API, which is available to Claude Enterprise organizations only. It returns plugins from two places: the marketplaces that the organization owns and the personal marketplaces of its members. Results are sorted by `created_at` in descending order, so the most recently created plugins come first. The call is made with an Enterprise Admin API key and requires the `read:plugins` scope.